**Q: I have an eval harness wired to OpenAI chat completions. Must I rewrite it against Anthropic's SDK before I can compare Claude models?**

For a test, no. On February 27, 2025, Anthropic launched an OpenAI-compatible API endpoint meant for trying Claude models inside existing OpenAI integrations. Three values had to change:

1. the API key
2. the base URL
3. the model name

The scope matters for a harness. This compatibility layer was announced as supporting core chat completions functionality, so if your evals depend on anything beyond that core, check those parts before you trust the comparison.